Rafael runs platform security at a logistics firm. His read-only agent describes plausible overflows in an in-house barcode parser, but a teammate still compiles and crashes each one by hand before filing a ticket. Rafael would like the agent to do that confirmation itself.

The Claude Cookbook's vulnerability detection agent (Claude Agent SDK, Python, `claude-opus-4-7`) describes this upgrade. The notebook's bug-finding step is limited to reading:

```python
allowed_tools=["Read", "Grep", "Glob"],
disallowed_tools=["Bash"],
```

A production version would add `"Bash"` to `allowed_tools`, so the agent can compile the target with `-fsanitize=address` and confirm each crash.

The warning attached to that change matters: such a setup belongs inside a locked-down container. For that reason the notebook itself stays read-only. Rafael should have the locked-down container ready before he grants shell access, and he needs authorization to assess whatever code the agent is pointed at.